`page` on Claude Managed Agents (beta) list endpoints expects an opaque cursor, not a page number. Valid values come from an earlier response, out of either its `next_page` or its `prev_page` field. On endpoints that support sorting, each cursor encodes the `order` (`asc` or `desc`) of the request that produced it, and reusing the cursor with a different `order` returns 400. Filters and `limit` are free to change from one paginated request to the next.